Fetching one memory version in Claude's beta Memory Stores API needs the store ID and the version ID in the path, but no memory ID, because versions sit directly beneath the memory store. That operation, Retrieve a Memory Version, is `GET /v1/memory_stores/{memory_store_id}/memory_versions/{memory_version_id}`. Dropping the final segment gives List Memory Versions: `GET /v1/memory_stores/{memory_store_id}/memory_versions`.